At a game studio, an agent's scripts request a "publish build" action that a producer must approve. The build machine's API key sits where those scripts can read it.

That placement defeats the approval. The TypeScript reference custom tool loop for Claude Managed Agents (`@anthropic-ai/sdk` 1.19.0 or later, beta namespace) accepts the first processed `user.tool_confirmation` for a call as the decision, no matter who sent it:

```typescript
if (!states.has(event.tool_use_id)) states.set(event.tool_use_id, event.result);
```

`states` maps call IDs to their state. The rule lets another client or an earlier run of the process approve. It also means that a script able to use an API key, a Claude API access token or a self-hosted worker's cloud credentials can approve its own call.

Keep those credentials out of the script's reach. Where that isn't possible, record the producer's answer before sending it, and run an `ask` call only if that record allows it.